**I'm drafting our engineering roadmap. What's the hard deadline for getting off Claude Opus 4.5?**

January 22, 2027. That is the retirement date for Claude Opus 4.5 (`claude-opus-4-5-20251101`), so any application that still sends it requests needs to be moved before then.

Today the model is in the deprecated stage, which began on November 23, 2026. Deprecated means that Claude Opus 4.5 still functions but is no longer recommended. For the roadmap item itself, write down Claude Opus 5.6 as the target: it is the current Opus model and the replacement that Anthropic recommends. Anthropic also publishes a migration guide for Claude Opus 5.6 that covers what changes when you come from Claude Opus 4.5.